**A colleague who took Claude Academy's K-12 course keeps mentioning "the loop." What is she talking about?**

She most likely means the Description-Discernment loop from Claude Academy's "AI Fluency for K-12 Educators" course. It presents fluent AI use as a tight cycle with four moves. You describe what you want. The model responds. You discern which parts of that response are useful. Then you describe again, more sharply than before.

Suppose you ask for a leveled text, read the draft, and notice that the vocabulary goes unexplained. Your next prompt names that gap. Noticing it was Discernment, the judging half of the loop, and the improved request is Description, the communicating half. Each pass feeds the next one.